**Q: Quick check: no `.thinking(...)` call on the builder means no thinking, right? Java, Claude API.**

**A:** That depends on the model. It holds for Claude Opus 4.8 and Claude Opus 4.7, where a request without `.thinking(...)` runs with no thinking. Claude Opus 5 reverses it: thinking is on by default, and leaving the call out runs adaptive thinking, the mode in which Claude decides when and how much to think. For Claude Opus 5, an omitted setting behaves the same as adding this line in the Java SDK:

```java
.thinking(ThinkingConfigAdaptive.builder().build())
```

Turning thinking off on Claude Opus 5 takes an explicit `ThinkingConfigDisabled`, which is accepted only at effort `HIGH` or lower and returns a 400 with `XHIGH` or `MAX`.